The follow-up request in a Claude Messages API tool loop, sent after Claude calls a tool, has three ingredients. It starts as a full repeat of the first request. An `assistant` message holding the first response's `content` array is appended to `messages`, followed by a `user` message holding a `tool_result` block. The two appended messages look like this:

```json
[
  {
    "role": "assistant",
    "content": [
      { "type": "thinking", "thinking": "", "signature": "EosnCkYICxIMMb3L" },
      {
        "type": "tool_use",
        "id": "toolu_01T1x1fJ34qAmk2tNTrN7Up6",
        "name": "get_weather",
        "input": { "city": "San Francisco" }
      }
    ]
  },
  {
    "role": "user",
    "content": [
      {
        "type": "tool_result",
        "tool_use_id": "toolu_01T1x1fJ34qAmk2tNTrN7Up6",
        "content": "Morning fog, then sun. High of 64°F, wind 15 mph."
      }
    ]
  }
]
```